`/telegram:configure` gives the Claude Code Telegram channel its bot token. The channel is a research preview plugin that pushes Telegram messages into a running session. With the plugin installed, run the command in Claude Code using the token from BotFather:

```
/telegram:configure <token>
```

The token is saved to `~/.claude/channels/telegram/.env`. As an alternative, you can set `TELEGRAM_BOT_TOKEN` in your shell environment before you launch Claude Code.